**`/model` warning on mid-conversation switches in Claude Code**

`/model` was improved in Claude Code 2.1.108 (April 14, 2026) to show a warning before switching models in the middle of a conversation. The reason for the warning was that the next response after such a switch re-reads the full conversation history uncached, meaning without the benefit of the prompt cache.